**Installed `anthropic[mcp]`. Which module do the Python MCP helpers come from, and what's in it?**

Import them from `anthropic.lib.tools.mcp` in the Anthropic Python SDK:

```python
from anthropic.lib.tools.mcp import (
    async_mcp_tool,
    mcp_message,
    mcp_resource_to_content,
    mcp_resource_to_file,
)
```

These four client-side helpers convert Model Context Protocol (MCP) objects for the Claude API. `async_mcp_tool` turns an MCP tool into a Claude API tool, and `mcp_message` converts a prompt message to Claude API message format. `mcp_resource_to_content` makes a content block from a resource, while `mcp_resource_to_file` makes a file object for upload. The `mcp` extra needs Python 3.10 or later.